The maker of an inventory app for bike shops wants her coding agent to trigger the project's own test suite for a given file. So far she scans the agent's replies for phrases like "please run the tests" and guesses the path.

Claude Managed Agents lets her declare a custom tool: a named action with a description and a JSON input schema. In the TypeScript SDK it is an entry with `type: "custom"` in the agent's `tools` array, next to the built-in `agent_toolset_20260401` entry. Listing `test_path` under `required` marks the path as a mandatory input.

```typescript
const agent = await client.beta.agents.create({
  name: "Code Reviewer",
  model: "claude-opus-5-6",
  tools: [
    {
      type: "agent_toolset_20260401",
      default_config: { enabled: true, permission_policy: { type: "auto" } },
      configs: [
        { name: "web_fetch", enabled: false },
        { name: "web_search", enabled: false },
      ],
    },
    {
      type: "custom",
      name: "run_tests",
      description: "Run the test suite",
      input_schema: {
        type: "object",
        properties: {
          test_path: { type: "string", description: "Path to test file" },
        },
        required: ["test_path"],
      },
      permission_policy: { type: "auto" },
    },
  ],
});
```